Sending linked issues along with a release that is being created or updated in a TestDino project requires a specific format: a JSON array. The rule holds for both `create_release` and `update_release`, the two tools Claude is told to use for release changes. It appears among the important details of the `testdino-releases` skill, from the TestDino plugin in anthropics/claude-plugins-community, and the parameter it governs is `linkedIssues`.